**Q: I own an organization in Claude for Government, and we inherited a connector from our tenant admin. I'd like my members to have a different tool policy on it. Can I change it?**

You can, as long as no level above yours has locked the **Connectors** card. Go to **Settings > Config**, open the **Connectors** card, click **Add connector**, and create one with the same name as the inherited connector. Members at your level then receive your entry. Expect to fill everything in yourself: Claude for Government doesn't copy the inherited connector's details or its stored secret. You enter the MCP server's address, the authentication and the tool policy again, so have any shared secret on hand before you start.